**The permission exists, so why does the check fail?**

Olumide can see it plainly in Azure: Anthropic's app has read permission on the subscription that hosts his solar-installer quoting tool. A colleague added it by clicking through Azure's web console. The connection check still fails.

How the role was granted matters. When an Azure subscription is being linked in Claude Platform's Verification Portal, a Reader role given to Anthropic's app by some route other than the Verification Portal's commands, such as the Azure portal, can leave it at "Couldn't verify access". If retrying and the causes listed under the message haven't helped, the repair has two parts:

1. Delete that role assignment.
2. Have a subscription owner run the second of the Verification Portal's two commands again.

**Back to instructions** brings the setup back on screen for the owner.